**Three Ways Work Starts in Claude Tag**

In Claude Tag, Anthropic's product for using Claude in Slack, work can begin in three ways. They differ mainly in what triggers Claude.

**A direct mention.** Here a person starts the work by typing @Claude in a thread or channel. The conversation can be long or messy; Claude takes in the context everyone already shares and responds to the decisions or open questions in it. Typical requests include running the numbers, filing a ticket or organizing a chaotic chat into action items.

**A standing instruction.** In this case a person sets the instruction a single time, and @Claude then operates without any mention, whether now or later. Standing instructions suit ongoing duties: watching a channel, running a weekly digest or another routine, flagging whatever is urgent, or paging the right person.

**Claude stepping in.** The third route begins with Claude. Anthropic says @Claude "doesn't wait to be asked." It can bring back a thread that has gone quiet, announce that a deploy is live, or tag someone when a decision needs that person's call.

The direction of the tag is one way to tell these apart. With a mention, a person tags Claude. Under a standing instruction, no tag is needed for Claude to act. When Claude steps in, it may be the one tagging a person.

Anthropic also makes a claim about how this develops over time: the longer Claude works with a team, the more it understands how the organization thinks, how decisions get made and who owns what.